A head of people at a growing retailer has found a regional manager who lives in a state where the company has never employed anyone. The hiring manager wants the letter sent today.

Anthropic's claude-for-legal repository includes an employment-legal plugin whose hiring-review skill addresses this case. The skill tells Claude to look up the hire's state or country in the jurisdiction table kept in `~/.claude/plugins/config/claude-for-legal/employment-legal/CLAUDE.md`. If the location is absent, it is a new jurisdiction, and Claude is to flag it in these words:

"First hire in [state]. The jurisdiction table doesn't cover this. Research needed before offer goes out."

The flag gives her three pieces of information: this is the first hire in that state, the configured table does not cover it, and research has to come before the offer is sent.